**Argument order for the label transfer and dataset integration scripts in the scvi-tools skill?**

The two scripts put the output directory in different positions. In the scvi-tools skill of Anthropic's Bio-Research plugin, label transfer with scANVI takes the reference model directory first, the query file second and the output directory last:

```bash
python scripts/transfer_labels.py ref_model/ query.h5ad results/
```

Multi-dataset integration starts with the output directory, and the datasets follow it:

```bash
python scripts/integrate_datasets.py results/ data1.h5ad data2.h5ad
```

In both commands `results/` is the output directory. It is the third argument to `transfer_labels.py` but the first argument to `integrate_datasets.py`, where `data1.h5ad` and `data2.h5ad` are the datasets to be integrated.